**Postmortem: a model switch that saved less than forecast**

**Summary.** A ticket-routing agent on the Claude API moved from Claude Sonnet 4.6 ($3 per million input tokens) to Claude Sonnet 5.6 ($2 per million). The forecast promised a one-third cut in input cost, and the real saving was much smaller.

**Cause.** The forecast reused token counts from the old model. Tokens are the pieces of text that a model processes, and their number varies with the tokenizer, the language, and the content type. Claude 4.7 and later models, plus Claude Mythos Preview (`claude-mythos-preview`), use a newer tokenizer that yields approximately 30 percent more tokens for identical text.

| Case | Input tokens | Input cost |
| --- | --- | --- |
| Claude Sonnet 4.6 | 100,000 | $0.30 |
| Claude Sonnet 5.6, forecast | 100,000 | $0.20 |
| Claude Sonnet 5.6, newer tokenizer | about 130,000 | about $0.26 |

**Detection.** An engineer reviewing usage tracking in the Claude Console saw token consumption rise while ticket volume stayed flat.

**Actions.**

- Count sample requests with Token counting, passing the ID of the model under consideration, before any future switch.
- Turn on prompt caching for the routing rules that every request repeats, since caching lowers the cost of repeated context.
- Review token consumption regularly to find further optimization opportunities.
- Follow the recommended selection order for new agents: begin with Claude Opus 5.6, which suits most workloads, and afterward test a lower effort level, Claude Sonnet 5.6, or Claude Haiku 5.5.
- Compare models by cost per completed task, because the per-token price alone misled this forecast.